A per-organization copy is an additional entry in the Compliance API Activity Feed, the log of organization activity served at `GET /v1/compliance/activities`. The feed records sign-ins, sign-outs, and some setting changes once for the parent organization, then adds one copy for every linked organization that the activity applies to. Each copy carries an `id` of its own, and its `organization_id` names the organization that received it. A key restricted to one organization reads the copies belonging to that organization. Activities from before December 2026 have no copies.